A program manager dreads each planning cycle: the research is done and the files are collected, but turning them into a first written plan takes weeks. He wants to know whether any company has handed off that first draft. IDC, the technology intelligence firm, did so with Cowork, one of Anthropic's Claude products. According to Anthropic's October 28, 2026 article, IDC's product teams gave Cowork their research and internal files, and it wrote the first draft of the plan. Planning sprints that took three weeks were down to three days. The article reported a second time saving alongside that one: writing a new test to check that code works took IDC about 20 minutes, where it had previously taken days.